Thumbtack's plugin for Claude, according to its marketplace listing, lets users browse recommendations and connect with the right pro, a local home service professional. The listing says this makes it easier to move from planning a home project to hiring someone for it, and that users can do so without leaving the conversation with Claude.